Suppose you linked your Linked billing app on Claude Platform (beta) to your own organization, billing worked during **Testing**, and it fails once the app is published. That is the expected outcome if Anthropic has limited your organization to billing customers, since the link to the owning organization functions only while the status is **Testing**. The requests billed through it come back with `linked_billing_required`.